Ravi teaches a coding bootcamp and wants to package a code review routine for his students' assistants. His routine isn't a single block of text. It has a request from the user's side and a reply from the assistant's side, and he has been keeping both in a shared note that students copy from.

Prompts in MCP (Model Context Protocol) fit this shape. An MCP prompt defines a set of user and assistant messages that can be used by the client. Ravi defines the prompt in his Python MCP server with the `@mcp.prompt` decorator, and a student's MCP client requests it by name. In a Python client, a `get_prompt` method returns `result.messages`, and those messages form a conversation ready to be fed directly into Claude.